Workspace membership decides where an Anthropic service account (`svac_...`, a named non-human identity) can act on the Claude API. Every service account is a member of the organization's default workspace. Acting in any other workspace requires adding the service account as a member of that workspace. The requirement covers federated tokens from Workload Identity Federation as well as service account keys scoped to the organization.